**Q: We're a two-person team, and nobody has time to look after an isolated runtime for model-written scripts. If we use a hosted option, can Claude still work with files and a shell there?**

It can. The Claude API's code execution tool is meant for this situation, where Claude needs to run code in a sandbox that you would rather not manage. Anthropic hosts the container, and it comes with file and bash sub-tools built in, so Claude can handle files and issue shell commands inside that environment. Because code execution is a server-side tool, you declare it in `tools` and it runs on Anthropic infrastructure, with no execution on your side.